**`evaluate(X, y, classifier, batch_size)`**

`evaluate` is the Python scoring function in the Claude Cookbook guide "Classification with Claude" (May 19, 2024). It runs the `classifier` function on all test examples in `X`, using concurrent execution for speed. It then calculates accuracy metrics against the expected labels in `y` and generates a confusion matrix, a table of true categories against predicted ones. The `batch_size` parameter controls how many concurrent API requests are made, and its default is the constant `MAXIMUM_CONCURRENT_REQUESTS`.

```python
def evaluate(X, y, classifier, batch_size=MAXIMUM_CONCURRENT_REQUESTS):
    ...
```